**Q: An "MCP app" is basically a normal MCP server with some UI on top, right? Not a new protocol?**

That's right. Anthropic's `build-mcp-app` skill, part of the `mcp-server-dev` plugin, defines an MCP app as a standard MCP server that also serves UI resources, meaning interactive components rendered inline in the chat surface. It calls the UI layer additive: underneath, you still have tools, resources and the same wire protocol.

The skill also says you build such an app once and it runs in Claude, in ChatGPT and in any other host that implements the apps surface. If you have never built a plain MCP server, the plugin's `build-mcp-server` skill covers that base layer.